A board-game rules helper highlights the paragraph behind each answer, yet it always lights up one paragraph too many. It sometimes crashes on rulebooks sent as a single paragraph. The developer treats the ending number in each citation as the last paragraph to include.

The rulebooks go to the Claude Messages API as `search_result` blocks, each with a `content` array of text blocks. In a `search_result_location` citation, `start_block_index` is the 0-based position of the first cited block in that array. The `end_block_index` is exclusive: it marks where the range stops and is always greater than `start_block_index`. The pair describes the slice `content[start_block_index:end_block_index]`.

For a search result with only one text block, the citation reads:

```json
{
  "start_block_index": 0,
  "end_block_index": 1
}
```

No block 1 exists there, which explains the crash. Highlighting should stop just before `end_block_index`.